Grace automates release checks with Claude Code in `dontAsk` mode, with nobody at the keyboard. One step has Claude listen to a WebSocket feed of deployment events, and it is denied on every run. Her settings contain an ask rule written `Bash(*)`.

In Claude Code v2.1.319 or later, an ask rule written `Bash` or `Bash(*)` covers WebSocket watches opened by the Monitor tool, Claude's background watcher. The user is asked to approve the watch, and where nobody can answer, as in `dontAsk` mode, Claude Code denies it.

Four things can't give that approval: an allow rule, a `PreToolUse` hook, `bypassPermissions` mode, and the auto mode classifier. A `PermissionRequest` hook can approve the watch.

For her unattended runs, Grace can narrow the ask rule to the commands she means, such as `Bash(rm *)`, which lets these watches run.